Client tools and the advisor tool are the tools that `messages/count_tokens`, the Claude API's token counting endpoint, is able to count. A request that carries any other server tool, such as web search or code execution, returns an error instead of a number. The advisor tool comes with a limit on what the number means: it covers the executor's first sampling call only, so it should not be read as covering anything after that call.